A nonprofit's volunteer coordinator can reach fewer records through Claude than her director can, although both use the same connected database app. The organization has no identity provider, so the part-time admin isn't sure where the limits come from.

The connector uses Claude-issued auth, the beta option of Enterprise-managed auth on Claude's Team and Enterprise plans, in which Claude signs members into the connector. Here, access decisions, scoping and the data each connector can reach are governed by two things: the organization's Claude settings and the connected service's permissions. On the Claude side, the admin opens Organization settings > Connectors, selects the connector and reads Applied roles and Scopes on the Configuration tab, along with any narrowing on a role's Connectors tab. On the service side, he checks what the coordinator's own account is permitted to do.